**New to Agent Skills. How do I check that my skill's description actually gets the skill picked up?**

Install the skill, send each of your eval queries (realistic test prompts) through the agent, and watch whether the agent invokes the skill for each one. That is the basic test.

Before you start, confirm that the skill is registered and discoverable by the agent you are testing with. The mechanism for that differs from one client to another: it might be a skills directory, a configuration file, or a CLI flag. Because Agent Skills does not work the same way in every client on this point, find out how your particular client discovers skills before running the queries.